An engineer is moving a warehouse-scheduling service to Amazon Bedrock. She copies over the model name `claude-fable-5-2` from her Claude API configuration, then stops to check what Bedrock expects and which endpoint to call.

Bedrock has two requirements for these models. First, Claude Fable 5.2 and Claude Mythos 5.2 are served there on the `bedrock-runtime` endpoint and no other. Second, the request identifies the model with an inference profile ID. Examples are `global.anthropic.claude-fable-5-2` for Claude Fable 5.2 and `global.anthropic.claude-mythos-5-2` for Claude Mythos 5.2. Her service should target `bedrock-runtime` and replace the plain model name with the Fable profile ID. The Mythos ID is relevant only to organizations verified through Anthropic's verification programs, since Claude Mythos 5.2 is restricted to them.